**We raised effort on Claude Opus 5.6 and our eval scores still miss the target. Is there anything stronger?**

Yes: Claude Fable 5.2, model ID `claude-fable-5-2`, is the most capable Claude model. Your case is one of the two reasons to move up to it. Use it when your evals on Claude Opus 5.6 at higher effort still fall short, which you've now seen, or when the task involves demanding reasoning and long-horizon agentic work. Point your requests at `claude-fable-5-2` and rerun the same evals to compare. An organization that uses zero data retention should check the data retention requirements before choosing Claude Fable 5.2.